# Switching Claude Code sessions off, local and cloud

An IT manager at a regional bank, Tomás, has been asked whether he can stop staff from running the coding agent on their laptops and, separately, whether he can stop it from running remotely. For Claude Code the answer comes in two parts.

Local sessions can be turned off in the desktop app with the managed setting `disableDesktopLocalSessions`. Managed settings are the centrally administered rules for local sessions. The limit is that this switch covers the desktop app only: local sessions cannot be turned off in the terminal, so a developer working there is unaffected.

Cloud sessions, which run on Anthropic-managed infrastructure, are controlled elsewhere. A cloud sessions toggle for the organization lives in claude.ai admin settings, and that is where Tomás allows or disallows them.